Prompt caching on the Claude API is eligible for zero data retention (ZDR), with restrictions that apply to Covered Models. Prompts and Claude's outputs are not stored. KV cache representations and cryptographic hashes are held in memory for the cache TTL, the lifetime of the entry, and they are promptly deleted once it expires.